Content blocks holding the agent's reply arrive in a Claude Managed Agents (beta) session as `agent.message` events. On the input side, the event to send depends on the purpose. To set a goal that the agent should work toward, which the platform calls an outcome, the client sends `user.define_outcome`. To pass along text, a picture or a document, it sends `user.message`.